# Review of a Claude Code permissions change

Claude Code permission rules use exact tool names, listed under `permissions.allow` and `permissions.deny` in settings. A teammate proposed these entries:

```
permissions.allow:
  TaskOutput
  SendFeedback
  TaskCreate
  TaskList

permissions.deny:
  Artifact
```

**`TaskOutput`: remove it.** Claude Code removed this tool in v2.1.277. It previously retrieved output from a background task. Claude now opens a background task's output file with the `Read` tool instead.

**`SendFeedback`: remove it too.** This tool was removed on December 7, 2026. Before that date it drafted feedback reports for you to review and send.

**`TaskCreate` and `TaskList`: the set is incomplete.** Claude Code has four task-tracking tools. `TaskCreate` adds a task to the task list, and `TaskList` shows all tasks with their current status. The two missing ones are `TaskGet`, which retrieves details for a specific task, and `TaskUpdate`, which changes status, dependencies, or details and also deletes tasks. If the list is meant to cover task tracking, name all four. Claude Code provides them by default only on certain models, and other models need an opt-in.

**`Artifact`: keep it as written.** An artifact is a private, interactive HTML page published to claude.ai. The author asked whether Claude could get around this rule through the `mcp__claude-artifacts__*` tools, which publish, update, and read artifacts. A bare `Artifact` rule, meaning the name with no parentheses, still applies when Claude calls those tools instead of `Artifact`. That holds for deny rules and for ask rules.